Dana writes mobile apps and spends most of her working day in the Claude desktop app. She has grown tired of looking at the same plain screen and wonders whether she can change the appearance of her coding sessions.

A plugin in the Claude marketplace does this. Modify Your Claude Code Desktop by MakeBox customizes how Claude Code looks in the Claude desktop app. It gives her two routes. She can pick one of 39 themes, which come with moving backgrounds, or she can make her own design using her colors, logo, sound, buttons and links. If she wants a quick change, a ready theme is enough; if she wants the window to carry her studio's colors and logo, the custom design covers that. The marketplace listing for the plugin has an "Add to Claude" button.